Which instructions apply to an upgrade to Claude Opus 5.6 depends on how the application reaches Claude. A team whose agent runs on Claude Managed Agents follows that product's steps for moving an agent to a new model. A team whose code sends Messages API requests to Claude Opus 5.5, an older Opus model, or Claude Sonnet 5 or a newer Sonnet uses the Claude Opus 5.6 migration guide.